**Suppose my driver gets `[1300, 200]` and the screenshot is only 1280 wide. How should it respond?**

Refuse the call with a `ToolError`. In a driver built on the beta computer toolset class `BetaAbstractComputerToolset20260801`, moving an out-of-bounds point into range would click a spot Claude didn't choose. In the Anthropic Python SDK, raise `ToolError` from `anthropic.tools`. In the TypeScript SDK, throw the one from `@anthropic-ai/sdk/helpers/beta/toolsets`:

```typescript
import { ToolError } from "@anthropic-ai/sdk/helpers/beta/toolsets";

const SCREENSHOT_SIZE = { width: 1280, height: 720 };

function checkPoint(coordinate: number[]): void {
  const [x, y] = coordinate;
  const { width, height } = SCREENSHOT_SIZE;
  if (x < 0 || x >= width || y < 0 || y >= height) {
    throw new ToolError(`[${x}, ${y}] is outside the ${width}x${height} screenshot`);
  }
}
```

Claude reads the error message and can send a corrected call.